Bids at a construction firm are assembled by one Claude Managed Agents agent, and the developer wants it to pass cost estimates to a second agent. His first draft placed `subagents` directly inside `multiagent`, one level too high.

In the Anthropic Terraform provider, `multiagent` is an object with exactly one key, the dated type name `multiagent_20261001`. That type lets an agent hand work to subagents, start workflow runs and consult an advisor model, and its `subagents`, `workflows` and `advisor` settings all belong inside it. On the bid agent's `anthropic_beta_agent` resource, which calls a beta API, he writes:

```hcl
multiagent = {
  multiagent_20261001 = {
    subagents = {
      enabled = {
        predefined_agents = [
          { agent = {
            id      = anthropic_beta_agent.estimator.id,
            version = anthropic_beta_agent.estimator.version
          } }
        ]
      }
    }
  }
}
```

Because the entry references the estimator's `version`, an apply that changes the estimator updates this list too.